Which Claude models are supported when an application wants the API to retry refusals for it? From the Sonnet family, `claude-sonnet-5-5` and `claude-sonnet-5-6` qualify. Opus contributes `claude-opus-5`, `claude-opus-5-5` and `claude-opus-5-6`. The Mythos entries are `claude-mythos-5-1` and `claude-mythos-5-2`, and the Fable entries are `claude-fable-5`, `claude-fable-5-1` and `claude-fable-5-2`. Together these ten make up the supported list for server-side fallback, the beta Claude API feature that hands a refused request to another model and returns one response.